**Something I keep wondering about: if AI keeps getting smarter and cheaper for everybody, what's left to set one company apart? Has anyone at Atlassian talked about that?**

Sherif Mansour, Head of AI at Atlassian, addressed it in Anthropic's case study on the company. His argument starts from an assumption: every customer, Atlassian included, has access to more and more intelligence every year, and the cost drops at the same time. Under that condition he asked, "what is the most sustainable differentiation any company can have?" His answer was "It's just the context." Mansour acknowledged that the word sounds abstract and explained that "the context is really just the knowledge they have everywhere." The case study says Atlassian's Teamwork Graph is built to solve that context problem.